High-stakes decisions go to a person, and high-volume work goes to the tool. That split, together with a setup built to be highly specific, is what lets one Miro manager trust AI output. The manager is Nicole Judson, who works in influencer marketing and built an Influencer Content Reviewer that takes a first pass at creators' scripts and captions. The tool is Claude Cowork, and in her Q&A with Anthropic she said humans stay in the loop throughout.